"Theme Claude Code on desktop" is an entry in Anthropic's Claude changelog. It announced that users can now theme Claude Code inside the Claude desktop app by using mods. According to the entry, a theme made this way covers two visual elements: the colors of the app's Code tab, and a backdrop placed behind the user's conversation with Claude.